# Review comments on a draft report citing Anthropic's Chartography results

The draft proposes a chart-reading agent on Claude Managed Agents. Four of its sentences need changes.

> "These scores place Claude on the public Chartography leaderboard."

Remove this. Anthropic ran Surge AI's 100 questions with tools on Managed Agents, and Claude Sonnet 4.6 graded in place of the reference judge. The scores are valid only for comparing Anthropic's configurations with each other. The Claude Opus 5.5 system card is not comparable either, since it uses a different grader and `max` effort. State also that run-to-run spreads reached 10 points.

> "Adding a Claude Fable 5.1 advisor gives Claude Opus 5.5 expert help on every chart."

An advisor is a second model that the executor, the model doing the work, may consult. Configuring one does not mean it gets used. At `low` effort, Opus 5.5 consulted Fable 5.1 on one task out of 300. Scores were 59, 63 and 63 with the advisor set up and 70, 68 and 68 without it.

> "We run one chart each night and will pay the published per-chart price."

The published price assumes routine traffic. A session's opening request gets the agent's shared system prompt and tools from the prompt cache when a session of that same agent ran in the 5 minutes before. A lone nightly chart does not meet that condition. Anthropic put the extra at about $0.03 USD for Claude Opus 5 or Claude Opus 5.5 and about $0.12 USD for Claude Fable 5.1.

> "The costs are all-inclusive."

They leave out sandbox time. The omission was small, under 1% on the August 2026 runs, but the sentence should say so.